**Watching Claude Code work in real time**

To see Claude's tool calls and responses as a Claude Code session runs, follow the session's JSONL transcript file. Anthropic's article on configuring hooks (December 11, 2025) first uses a SessionStart hook, a command that fires when a session begins, to record where each transcript lives:

```json
{
  "hooks": {
    "SessionStart": [
      {
        "hooks": [
          {
            "type": "command",
            "command": "jq -r '\"Session: \" + .transcript_path' >> ~/.claude/sessions.log"
          }
        ]
      }
    ]
  }
}
```

With the path known, the article's command for live viewing is `tail -f /path/to/transcript.jsonl | jq .`, with the logged path in place of the placeholder.